**Trying Claude API betas without hand-built requests**

Whenever the author of a knitting-pattern assistant wants to test something new in the Claude API, she leaves her normal Python client aside and assembles the HTTP request by hand so that she can attach a special header.

The Anthropic Python SDK has a direct route. Beta features let developers try new functionality and give early feedback, and the client's `beta` property reaches most of them, though not necessarily all. Each feature has a beta header, a string that enables it. When creating a message, she calls through `client.beta` and adds that string to the `betas` list.

Here the header is the one for context editing:

```python
from anthropic import Anthropic

client = Anthropic()

response = client.beta.messages.create(
    model="claude-opus-5-6",
    max_tokens=1024,
    messages=[{"role": "user", "content": "Suggest a stitch for a scarf border."}],
    betas=["context-management-2025-06-27"],
)
```

Trying another beta feature means adding that feature's own header to `betas`.